**An event has `plugin_ids` in `updated_fields` but doesn't say which plugins. I'm new to Claude Tag, so how do I read this?**

`plugin_ids` tells you that a Claude Tag Bundle's plugins changed. The Activity Feed event is `ccr_agent_proxy_profile_updated`, where "proxy profile" means Bundle. The changed plugins go in `plugin_ids_added` and `plugin_ids_removed`, up to 100 in each.

Next, check `plugin_ids_incomplete`. An event with no value for it doesn't name the plugins that changed. A value of `true` means the lists might leave some out, and both can be empty for an organization that uses a customer-managed encryption key or couldn't be checked for one. The Bundle's plugin list shows what's stored now. The Claude Tag API is in beta, Claude Enterprise only.